**Q: We're moving our webhook route to a new path. Can I leave a 301 on the old URL so Managed Agents deliveries follow it over?**

Don't do that. Managed Agents webhook delivery never follows redirects, and any `3xx` response disables the endpoint immediately, on the very first attempt and with no retry. The endpoint's `disabled_reason` will read:

```
auto-disabled: endpoint URL returned a redirect (3xx)
```

The URL registered in the Console under Manage, Webhooks has to be the one that answers the POST directly. Check also for redirects added by a proxy or framework in front of your handler. If the endpoint has already been disabled, you can reverse that in the Console, but events emitted in the meantime aren't replayed.